**In what order do the budget-pause events arrive?**

*My dashboard replays Claude Managed Agents session streams, and I'd like to render a budget pause properly. Is it one event or several, and which comes first?*

It takes three steps, in this sequence:

1. `session.thread_status_idle` with `stop_reason: budget_reached`, emitted for each thread as that thread pauses.
2. `session.usage`, a snapshot of the session's cumulative usage and tracked list cost.
3. `session.status_idle` with `stop_reason: budget_reached`.

So thread-level notices lead, the usage snapshot follows, and the session-level idle closes the sequence. Treat the third event as the signal that the session is paused. A thread whose final request both crosses the cap and finishes its turn reports `end_turn` in step 1, while the session still reports `budget_reached` in step 3.